Nobody on Hiroshi's team remembers turning anything on, yet his status script reports that the Compliance API is enabled. He administers the Claude API organization of a regional games studio, and that organization sits under a parent organization run by the studio's head office.

Inheritance can explain the result. When an organization with a parent calls the beta Get Compliance Settings endpoint, `GET /v1/organizations/compliance_settings`, the `state` field it reads is inherited from the parent's configuration. The exception is an organization that has the Compliance API on by itself, which reads `enabled`.

So `"state": {"type": "enabled"}` in Hiroshi's response has two possible origins: the head office's configuration, or the Compliance API being on for the studio's own organization. The parent's configuration is the place to look if his team changed nothing.